A QA lead keeps running into the same trouble: three developers share a single test server, and one person's half-finished change or altered setting breaks testing for everyone else. He wants each proposed change to be tried out on its own before it reaches customers.

Railway, a cloud provider in the Claude Marketplace, describes a feature for this under the heading of previewing every change. Railway lets developers spin up isolated environments for pull requests, for staging or for experiments, and each environment has its own variables. Because the environments are isolated and their variables are separate, his team could give each pull request its own environment, keep another for staging, and start a further one when someone wants to try an idea, with each one configured independently of the rest.